**Q: Can any Claude API account call Mythos 5.2, or is it gated? I'm assuming I just type the ID and go.**

It is gated. Claude Mythos 5.2, whose model ID is `claude-mythos-5-2`, is available to verified organizations only. When someone says "mythos" with no version, or "mythos 5.2", that ID is the one they mean, but knowing the string does not give your organization access. If your organization is verified, use `claude-mythos-5-2`. If it is not, use `claude-fable-5-2`, the ID for Claude Fable 5.2, which is the model that requests for the "most capable" or "most powerful" Claude model resolve to. Settle your organization's status before you write the Mythos ID into a config.